**Controlling persistent tool approvals in Claude Desktop**

An administrator who wants to decide whether Claude Desktop allows persistent tool approvals has had a true-or-false setting for it since the release of 2026-07-24, version v1.24012.9. In JSON delivered by a local file or by bootstrap remote configuration, the value goes in `persistentAlwaysAllowEnabled` inside the `mcp` object:

```json
{ "mcp": { "persistentAlwaysAllowEnabled": false } }
```

Deployments that push settings by device management (MDM, through a plist or the registry) use the flat key name instead, which is `mcpPersistentAlwaysAllowEnabled`.